**Porting notes: carrying the Python orchestration mode limits into your own codebase**

An orchestration mode on the Claude API is a developer-built switch under which the model fans substantive work out to parallel subagents through a tool named Workflow. When you move Anthropic's Python example into another project, these values define its boundaries:

```python
MODEL = "claude-opus-5-6"
REQUEST_TIMEOUT_SECONDS = 600
BASH_TIMEOUT_SECONDS = 60
TOOL_RESULT_MAX_CHARS = 8000
MAX_CONCURRENT = 10
DOC_TEST_MODE = bool(os.environ.get("DOC_TEST_MODE"))
MAX_TOTAL_SUBTASKS = 2 if DOC_TEST_MODE else 200
MAX_SUBAGENT_TURNS = 1 if DOC_TEST_MODE else 15
MAX_MAIN_TURNS = 1 if DOC_TEST_MODE else 30
JOURNAL_PATH = os.environ.get("ORCH_JOURNAL") or "orchestration_journal.json"
```

**Keep the two fan-out caps separate.** A single Workflow call may queue 200 subtasks, yet only 10 subagents execute at any moment. The gap lets the model lay out a long backlog without starting all of it. The PHP port is the exception: it runs sequentially and pays no attention to `MAX_CONCURRENT`.

**Plan to execute shell commands yourself.** The bash tool is Anthropic's `bash_20250124` definition, but the example runs it locally. Its timeout constant is 60 seconds, distinct from the request timeout of 600, and the tool-result limit is 8000 characters.

**Do not mistake the test branch for defaults.** Real runs allow 30 main-loop turns and 15 subagent turns. The values 1, 1 and 2 apply only when `DOC_TEST_MODE` is set, a variable meant for the automated docs harness. Leave it unset when you run the example.

**Preserve the journal fallback.** `ORCH_JOURNAL` supplies the journal path, and `orchestration_journal.json` is used when the variable is absent.